**Q: How much detail should I give about a slash command's inputs, and what kind of sample invocations are worth including? I've maintained CLIs for years but haven't documented a Claude Code command before.**

The plugin-dev plugin's command-development skill covers both in its `documentation-patterns.md` reference, which puts documentation in an HTML comment inside the command file. Under the ARGUMENTS heading, describe each argument along with its type information, its valid values or ranges, and its defaults. Under EXAMPLES, give concrete usage that spans common use cases, edge cases and expected outputs. The reference's template illustrates the pair:

```markdown
ARGUMENTS:
  arg1: Description of first argument (required)
  arg2: Description of second argument (optional, defaults to X)

EXAMPLES:
  /command-name feature-branch main
    → Compares feature-branch with main

  /command-name my-branch
    → Compares my-branch with current branch
```